**Question from someone tidying up:** I want a job that flags stale credentials in our Claude Tag Bundles. Which date field do I sort on, and can I delete automatically based on it?

**Answer:** Three RFC 3339 timestamps come with each credential in the beta Claude Tag API (Claude Enterprise organizations only). `created_at` records when it was added, `updated_at` when it last changed, and `last_used_at` when it was last used. For staleness, `last_used_at` is the relevant one, with two caveats. It is `null` (`None` in Python) until the credential's first use, so your sort has to handle missing values. It can also trail behind the most recent use, which means a credential may be more active than the timestamp suggests. Treat it as a signal for review rather than proof of inactivity.